Group mappings are the provisioning feature relevant when several organizations share one "parent org" under Claude single sign-on. If more than one Claude (Team or Enterprise) or Claude Console organization is connected to that parent, it is worth considering a unique group in the Identity Provider (IdP) for each of them. Details on enabling group mappings are in the Claude Help Center article "Set up JIT or SCIM provisioning."